**Q: I'm starting a browser app on the Zoom Video SDK and it emits a lot of events. Which ones do I actually have to handle?**

The Zoom plugin, a partner-built Claude plugin in Anthropic's knowledge-work-plugins GitHub repository, answers this in its video-sdk skill. That skill includes an event-handling guide for the Zoom Video SDK for Web, and the guide groups five kinds of events under the heading "Critical Events (Must Handle)": connection events, participant events, video events, audio events and screen share events. It describes these as essential for any Video SDK application. Within that group it adds two stronger labels, marking `connection-change` as required and `peer-video-state-change` as critical.